**Public data on where and for what work Claude is used**

How Claude is used from one country to another, in different occupations, and for different tasks is recorded in a dataset that is open to the public. Claude conversations are what the figures are measured from. That dataset, covering countries, occupations, and tasks, is called the Anthropic Economic Index.